Google Workspace (Drive, Calendar, Docs) is best connected to Claude Tag through a virtual user like `claude@yourcompany.example.com`, with the folders and calendars it needs shared to that user. An admin who uses a GCP service-account key with domain-wide delegation (DWD) should restrict the delegation to that single subject and to the minimum OAuth scopes. Without those limits, DWD can impersonate any user in the domain.